Two engineers on a museum audio-guide team disagree in code review. Both are editing the definition of an agent on Claude Managed Agents, the saved configuration that holds the model, system prompt and tools. One typed the setting for how hard the model works as a plain word. The other pasted a small nested object from an API response. Each believes the other's version will be rejected.

Both are valid. The `effort` field inside an agent's `model` object accepts a level string or an object:

```json
{"id": "claude-opus-5-6", "effort": "high"}
```

```json
{"id": "claude-opus-5-6", "effort": {"type": "high"}}
```

The level strings are `low`, `medium`, `high`, `xhigh` and `max`. The pasted version looked different because agent create and update responses echo `effort` in object form. The team can pick either spelling for its requests, as long as code that reads responses expects the object.